Early in 2026, Marisol was building one Model Context Protocol (MCP) server in Ruby and a second in Swift. She searched both SDKs for the ready-made error to send when a requested item is missing and found nothing to call.

That matched the survey in MCP proposal SEP-2164, created on 2026-01-28. It listed no resource-not-found error code for either SDK. The Ruby SDK left the matter to the server implementor, and the Swift SDK had no built-in handler. The entries reflect the SDKs at that date only.

Where the SDK leaves this to her, Marisol's own code produces the error. SEP-2164 says the server MUST return JSON-RPC code `-32602` (Invalid Params) for a resource that does not exist, SHOULD include the `uri` in `data`, and MUST NOT answer with an empty `contents` array.